A long-running coding job or agentic task can need more reasoning than Claude's High effort level gives, while the token cost of Max effort is more than you want to spend. Claude has a level built for that gap, provided you are using Opus 4.7 or a newer model. In the effort options it is called Extra high (xhigh), and it reasons more deeply than High without costing as many tokens as Max.